**Prompts, refusals and warnings in Claude Code 2.1.290: questions and answers**

These answers apply to version 2.1.290 of Claude Code, Anthropic's terminal coding tool.

**Why does `pyright` need permission?** The release stopped treating `pyright` as a read-only command, so the Bash tool asks before running it. Bash permission checks also cover more forms of `ps`, which request approval instead of running unasked.

**Why did a skill refuse its shell command?** Skills and custom commands reject a `!` shell command if it contains raw control characters other than tab and newline. The message points to their positions.

**What is the sandbox warning in /status?** It means that managed settings are ignoring user-configured sandbox allowRead paths or allowed domains. Doctor shows the warning too. A separate new warning covers a managed settings file that is a link to a file outside the managed settings folder.

**How can a pending gateway sign-in be cancelled?** The sign-in approval page of the Claude apps gateway has a Deny button. It ends the pending sign-in, so the waiting terminal stops within seconds.

**Why does the gateway log mention a certificate?** During the final 30 days before expiry, the gateway logs a warning about the certificate that it presents to the identity provider.

**Can a hook tell who triggered a permission check?** A hook is plugin code registered on an event. The `tool.check` event carries `agentId`, which separates a subagent's check from the main session's. A mod's `tool.check` hook can also read `ceiling` in the question and the verdict; it names the approval an organization requires for a tool.